**Questions plant staff ask about the connector options step**

These answers concern Step 12 of the `onboarding` skill in the Claude for Manufacturing plugin, which reports the options for connecting systems a plant has named. An MCP server here means a Model Context Protocol server for one of those systems.

*Can we skip this for now?*
Yes. Replying "Later" ends the step. Each system remains on the gaps list, the skill's list of what is still missing, with the note "connector options not reviewed". To bring the step back on its own, ask "what are our connector options".

*Should we have a password or API key ready?*
No. The step never takes a credential and never attempts a connection.

*Will it walk us through setting up one of these systems?*
Not for any system outside the four-row setup table. Describing those setup steps is the job of the plugin's `custom-connector` skill, after the plant chooses.

*Why were we told to check our vendor's docs instead of being given a link?*
That reply is prescribed for a system with no row in the plugin's registry of known systems when the session has no web search, which the skill describes as common in Cowork and in scheduled runs. Claude is told to say so and to give the line "not in our registry — check your vendor's docs for an MCP server". The skill bars supplying an address from memory, holding that a URL recalled rather than found is an invented one.

*A community-built server was listed. Is it endorsed?*
It is not. Third-party and community servers are named and marked "unofficial, not recommended" so that no one installs them believing they were checked. The step never recommends one, and a plausible-looking search result is never grounds for calling a system connectable.